**What the agent does in the Form Completion Assistant workflow**

The workflow example in the Form Completion Assistant use case (partner-built Zoom plugin, Anthropic's knowledge-work-plugins repository) follows a Zoom Cobrowse session after the support agent has joined. The agent sees step 2 of a loan form, with SSN and date of birth masked and everything else visible. Using the pen tool, the agent highlights the SSN field and says "Enter your SSN"; the typed value appears to the agent as `***-**-****`. The agent next highlights the date of birth. Once the form is submitted, the customer thanks the agent and the session ends.